An RS256-signed JSON Web Token swapped for an access token, in the manner RFC 7523 lays out, is a flow that Claude Tag can run on Claude's behalf. Claude Tag does the signing and the exchange itself, then attaches the access token it receives to Claude's outgoing request under `Authorization`. An administrator in a Claude Enterprise organization gets this behavior by adding a Bundle credential through the beta Claude Tag API and setting `auth.type` to `oauth2_jwt_bearer`.